**Signing in and out of Claude Code from the command line**

Someone who wants to sign in or out of Claude Code from a shell might try the short forms without the word `auth`. Those forms once launched a session. On December 10, 2026, version 2.1.345 made `claude login` and `claude logout` direct the user to the proper commands instead. For signing in the command is `claude auth login`, and for signing out it is this one:

```
claude auth logout
```